Some Model Context Protocol (MCP) servers are reached locally and others remotely, and choosing between the two does not narrow a developer's choice of official library. Local and remote transport protocols, the ways an MCP client and server connect, are both supported by every official MCP SDK. That includes the SDKs classified as Tier 2 (Java) and Tier 3 (PHP and Kotlin) in the 2026-07-28 MCP documentation.